Writing the container image for a recruiting assistant, a developer reaches the last line and must decide what command runs at startup. Today's sessions only rank résumés. Next quarter they should remember each hiring manager's preferences between sessions.

For a per-session container in a self-hosted Claude Managed Agents environment, two entrypoints work: the `ant` CLI command `ant beta:worker run`, or the SDK worker's `EnvironmentWorker(...).handle_item()`, which services one already-claimed work item. Memory stores, which hold files that persist across sessions, decide the matter. A session that attaches them requires `handle_item()`, because the CLI worker does not mount stores. The method reads its IDs and the per-session secret from injected environment variables, so in Python the call takes no arguments.

```python
await client.beta.environments.work.worker(workdir="/workspace").handle_item()
```

TypeScript names it `handleItem()` and Go `HandleItem()`.